**Someone at a meetup mentioned a "metaprompt" for bootstrapping a ticket classifier. What is it and where does it live?**

It's a recipe in the Claude Cookbook that has Claude write the first draft of a prompt for you, which is useful when you need a ticket classification prompt and don't want to begin from nothing. The recipe is the notebook `misc/metaprompt.ipynb` in the `anthropics/claude-cookbooks` repository, and it opens in Google Colab at this address:

```text
https://colab.research.google.com/github/anthropics/claude-cookbooks/blob/main/misc/metaprompt.ipynb
```

What you get is a first draft. For ticket routing, check that the finished prompt contains the text of the support request and asks Claude for two things: a one-sentence summary of the request and its intent, meaning the category label.